"Threat model first" is one of five parts of Anthropic's workshop "Cyber at the Frontier, Level 1." During this part, participants have Claude interview them and then draft a short threat model. The purpose of that document is to tell the participant which security findings matter. Attendees leave the 90-minute workshop with the threat model started.